To create a user with Zoom's SCIM2 endpoints, an integration sends a POST request, and that operation is identified by the operation ID `userScim2Create`. To list users it sends a GET request, whose operation ID is `userSCIM2List`. The Zoom Plugin's endpoint inventory in Anthropic's knowledge-work-plugins repository places both Zoom SCIM2 API operations on the path `/scim2/Users`:

```
POST /scim2/Users
GET  /scim2/Users
```